**`BetaManagedAgentsTriggerType`**

`BetaManagedAgentsTriggerType` is a type defined in the Claude API beta's Deployment Runs reference, where its description reads "What triggered a deployment run." It takes one of exactly two string values:

```
BetaManagedAgentsTriggerType = "schedule" or "manual"
```

The value `"schedule"` marks a run fired by the deployment's cron schedule. The value `"manual"` marks a run that was started by creating a session directly against the deployment.